**Worked example: one Claude session with the Taktile connector**

This illustrative example follows an analyst whose team runs automated decisions in Taktile and who has added the Taktile plugin from the Claude marketplace. The plugin is a connector: it makes her Taktile workspace available inside Claude so that she can build, test and explain automated decisions.

She begins with a decision that has already been made and that she needs to explain. Through the connector she finds it, since any Taktile decision can be located this way, and she reads its inputs and its outcome. She then compares versions, which the connector also supports.

Next she turns to the logic. The connector lets her build and edit draft decision logic, so she edits a draft that contains an AI step. Schemas and test data are also within the connector's reach, and she adjusts both.

Her last stop is Case Management, Taktile's area for cases. The connector's tools for a single case include `case_management__create_case`, `case_management__get_case`, `case_management__add_case_comment` and `case_management__complete_case_task`. She retrieves an existing case, adds a comment about what she found, and completes a task on it. Had she needed to set up a queue or a template, the connector lists `case_management__create_queue`, `case_management__create_template` and `case_management__create_template_version` among its Case Management tools.